**Q: I'm short on time today. If I take the fast setup for the privacy-legal plugin, I can still go back and do the long version later, right?**

Yes. The cold-start interview for privacy-legal, a plugin in anthropics/claude-for-legal, offers two paths, and the quick one can be upgraded at any time with `/cold-start-interview --full`.

The 2-minute quick setup records your role, your primary jurisdictions and which side of a DPA (data processing agreement) you sit on: processor, controller or both. Sensible defaults cover everything else. The 15-minute full setup adds your DPA playbook positions for both the processor and controller side, your PIA (privacy impact assessment) template structure taken from a reference PIA, your full regulatory footprint and your processing-activity seeds.